**Annotated reference: the settings keys behind workload authorization grants**

Two blocks of the self-hosted Claude Managed Agents settings file turn on workload authorization grants, a beta feature in which the server trades a signed grant for an agent's OAuth access token.

```yaml
mcp:
  allowed_hostnames:
    # Keep your other entries here
    - mcp.example.com:443
    # The issuer URL and the token endpoint share this host
    - login.example.com:443
agent_identity:
  # Keep your own issuer and signing key settings here
  wag:
    authorization_servers:
      - issuer: https://login.example.com
        # client_id: cma-deployment-1  # If it requires a client
        urls:
          - https://mcp.example.com/tickets
```

**`mcp.allowed_hostnames`** needs the host and port of three things: the MCP server, the authorization server and its token endpoint. An entry written without a port allows every port, so name each port in use.

**`mcp.private_hostnames`** applies to a new private host. If you control its DNS records, list its name here as well, and leave the port out.

**`agent_identity.wag.authorization_servers`** lists the authorization server by `issuer`, with `urls`. Add `client_id` if the authorization server requires a client. With Keycloak, `urls` holds only one MCP server's full URL.

**`urls` is not a request filter.** Whoever can save an agent or start a session can direct MCP requests to any path on an allowed host and port, whatever `urls` says. A port where a service trusts requests from your network must never be allowed. Have both the authorization server owner and the MCP server owner confirm before you edit the file that no needed port has such a service, and stop if either can't.

**`agent_identity.direct.audiences`** must not contain any token endpoint. If it did, an MCP server could offer an agent token at that endpoint as a grant.